# Questions from a Meeting SDK Developer Moving to the Zoom Video SDK for Windows

The answers below draw on the singleton hierarchy guide for the Zoom Video SDK on Windows, part of the partner-built Zoom plugin in anthropics/knowledge-work-plugins.

**Where does navigation begin?**
At `IZoomVideoSDK`. The equivalent root object in the Meeting SDK is `IMeetingService`.

**What replaces controllers?**
Helpers do. Where Meeting SDK code would call a controller getter such as `GetMeetingAudioController()`, Video SDK code calls a helper getter such as `getAudioHelper()`.

**Is there a rule for using helpers?**
The guide says that every feature follows the same pattern, which is to navigate to the singleton helper and then use it.

```cpp
IZoomVideoSDKVideoHelper* videoHelper = sdk->getVideoHelper();
videoHelper->startVideo();
```

Chat, commands and your own screen share all take this shape:

```cpp
sdk->getChatHelper()->sendChatToAll(msg);
sdk->getCmdChannel()->sendCommandToAll(cmd);
sdk->getShareHelper()->startShareScreen(monitorId);
sdk->getShareHelper()->stopShare();
```

**How does video subscription differ?**
The Meeting SDK relies on per-user renderers, and the Video SDK relies on a per-user Canvas or Pipe. A subscription therefore starts by getting the user, for example with `sdk->getSessionInfo()->getMyself()`, continues with `user->GetVideoCanvas()`, and finishes with `canvas->subscribeWithView(hwnd, aspect, resolution)`.

**Does share subscription change?**
Not in the guide's comparison, which shows both SDKs subscribing to a share via the callback's `IZoomVideoSDKShareAction`.

**How deep does the object tree go?**
One level deeper than before. The guide puts the Meeting SDK at a maximum of 4 levels and the Video SDK at a maximum of 5.